**A text-only turn that still produces a huge request**

*Odd one. Turn 30 of my Claude conversation is a five-word follow-up with no picture, yet the request is large and slow. Earlier turns had lots of base64 photos. Related?*

Very likely. In multi-turn conversations and agentic workflows, every request resends the full conversation history, and the complete bytes of each base64 image are part of that history. Your short follow-up therefore carries all the earlier photos, which can significantly increase request size and latency as the conversation grows.

Upload the photos to the Files API and reference each by its `file_id`. Payloads then stay small however many images accumulate. That fix isn't available on Amazon Bedrock or Claude Models on Google Cloud (Google managed), where base64 is the only image source.